The **Add-ins** page of the Microsoft 365 admin center deploys Claude for Microsoft 365 (early access in Claude for Government) in these steps:

1. Sign in to the admin center for your cloud with an account that can deploy add-ins.
2. In the left pane, select **Show all**, then **Settings > Add-ins**.
3. Select **Deploy Add-in**, then **Next**.
4. Under **Deploy a custom add-in**, select **Upload custom apps**.
5. Choose to upload a manifest file from your device, browse to the saved `manifest-fedstart.xml`, and select **Upload**.
6. On **Configure add-in**, choose who gets the add-in.
7. Select **Deploy**.